# Code review: verifying an Artifact version download in Python

This Python code handles the response from the Anthropic Compliance API's Code Artifact version download, `GET /v1/compliance/apps/code/artifacts/{artifact_id}/versions/{version_id}`, which returns a single file or, with `multi_file_format=zip`, a ZIP archive of a multi-file version.

```python
import base64, hashlib, json, zipfile

def download_ok(status, headers, body):
    digest = base64.b64encode(hashlib.md5(body).digest()).decode()
    return status == 200 and digest == headers["Content-MD5"]

def read_first(path, top_folder):
    zf = zipfile.ZipFile(path)
    index = json.loads(zf.read(f"{top_folder}/files.json"))
    entry = index["files"][0]
    return zf.read(f"{top_folder}/files/{entry['original_path']}")
```

**`Content-MD5` is not always there.** The base64 header accompanies only a single file stored uncompressed and is never on a ZIP archive. Compare the body with it when it is present, and do not require it.

**A `200` does not prove the body finished.** An error after the download has started stops the body early, with `200` already sent. One example is a file stored compressed that is too large once decompressed. A download that runs past a time limit, such as a large ZIP on a slow connection, stops the same way. For a single file without `Content-MD5`, the only sign is a transfer that aborts before its last chunk, and the caller should treat that as a failure.

**Handle incomplete archives.** The archive's one top-level folder holds the index `files.json` and, under `files/`, the included files. Because the index is written last, `read_first` should report the archive as incomplete when it cannot be opened or the index is missing.

**Use `exported_as`.** `original_path` is the file's path in the version, and names unsafe to save or open on some operating system are changed in the archive. `exported_as` already includes the top-level folder and `files/`:

```python
return zf.read(entry["exported_as"])
```